One assistant turn can hold several thinking blocks when Claude Opus 4.5 thinks between tool calls, and a single budget is shared by all of them. For that reason the Claude API drops the usual requirement that the budget stay below `max_tokens` and caps it at the model's context window instead, returning a 400 error for anything larger. This is how `budget_tokens` works under interleaved extended thinking, a deprecated thinking setting combined with the `interleaved-thinking-2025-05-14` beta.